Auctioneers rely on an agent that answers questions about lots while bidding is under way, and its developer had set it up for quicker replies at a higher price. After a model upgrade that sent only the new ID, that setting is gone.

In Claude Managed Agents (beta), `speed` (C#, Go: `Speed`) lives inside the agent's `model` field. The value `"fast"` runs the model in fast mode, at premium prices. An update to a new model replaces the whole `model` value, and when it leaves `speed` out, the setting is `"standard"`.

To keep fast mode, send it again. In Python, where `new_model_id` names a model that supports fast mode:

```python
client.beta.agents.update(
    agent.id,
    version=agent.version,
    model={"id": new_model_id, "speed": "fast"},
)
```

If the new model doesn't support the setting, the API returns a 400 error and leaves the agent as it is.